Every time a hiring manager brings someone new onto his team, he waits months before the person does useful work. He wonders whether any company has shortened that wait with an AI assistant. Chronograph, a portfolio monitoring and analytics platform serving institutional private equity investors, is one reported case. According to Anthropic's case study, Claude enabled Chronograph's new hires to contribute in Week 2, versus 2+ months previously. The company uses Claude Enterprise. The case study gives an example: within two weeks of starting, a junior Client Management team member explained Chronograph's GraphQL API to a client, drawing on client context from HubSpot, internal documentation from Notion and Claude's understanding of GraphQL. The manager can treat this as a result reported for Chronograph specifically.